# Troubleshooting: A Document Question Gets No Tool-Based Answer in an MCP Application

**Setting.** This entry concerns the Python project from the Claude Academy course "Building with the Claude API", in which an application uses a custom Model Context Protocol (MCP) client class, `MCPClient`, to reach an MCP server defined in `mcp_server.py`.

**Expected behavior.** The server provides the tools `read_doc_contents` and `edit_document`. In the course example, the question "What is the contents of the report.pdf document?" leads Claude to use `read_doc_contents`, and the application carries out that call by way of the MCP client.

**First check: run the client alone.** The client can be exercised directly, without the main application. Open it as an async context manager and print what `list_tools()` returns.

```python
async with MCPClient(
    command="uv", args=["run", "mcp_server.py"]
) as client:
    result = await client.list_tools()
    print(result)
```

The output should show the server's tool definitions, with both `read_doc_contents` and `edit_document` among them. If they are absent, the application has no way to offer them to Claude, so this is the place to start.

**Second check: walk through the full flow.** When the definitions print correctly, confirm each link in the chain, in order:

- Does the code fetch the available tools through the MCP client?
- Are those tools sent to Claude in company with the user's question?
- Does Claude decide to use a tool?
- Does the code then execute the requested tool through the MCP client?
- Is the tool's result returned to Claude, so that Claude can respond to the user?

Four of these five links depend on application code. Executing the tool is not the last step, because the user's answer comes from Claude after the result has been sent back to it.